**The folder that did not change**

Jonas supports a static-site agent written with the TypeScript Agent SDK. The agent ran `cd website && npm run build`, and the command went to the background. His status bar scans commands for `cd`, so it announced that the session had moved into `website`. The session had not moved, and the bar was wrong.

The `Bash` tool flags this case in its result type, `BashOutput`. The optional string `backgroundCwdHint` is set when a backgrounded command contained a directory-change builtin such as `cd`, `pushd`, `popd` or `chdir`. It notes that the session working directory didn't change. The field requires Claude Code v2.1.210 or later. Jonas now leaves the displayed folder alone whenever the hint is present and shows the hint's text to the operator.

```typescript
import type { BashOutput } from "@anthropic-ai/claude-agent-sdk/sdk-tools";

function showDirectoryNote(out: BashOutput) {
  if (out.backgroundCwdHint) console.log(out.backgroundCwdHint);
}
```